**A colleague told me the /brief command in the Legal plugin for Claude just produces a morning summary and nothing else. Is she right?**

She has described only one of its three uses. The command is:

```
/brief
```

It generates contextual briefings for legal work, and the Legal plugin's listing gives three kinds: a daily brief, topic research and incident response. The listing also shows this capability as a skill named brief. The morning summary she mentioned matches one suggested use, which is starting the day with a scan of legal-relevant items across sources such as email and calendar. As with the plugin's other outputs, the listing says briefings should be reviewed by licensed attorneys.